**Q: We already have a written reserve policy. If I give it to the litigation-legal in-house interview, it should pull from that and spare me most of the risk questions, yes?**

Yes. The In-house path of the `/cold-start-interview` skill in the litigation-legal plugin (anthropics/claude-for-legal) is "templates-first": when you upload an exemplar, Claude is told to read it and ask only about gaps.

Pillar 1 (Risk calibration) opens by asking for an existing risk-calibration memo, a reserve-policy document or an outside-counsel billing-guidelines doc. You can paste the contents or share file paths. From what you share, Claude is to extract the severity bands, materiality thresholds and authority ladder, then ask about whatever is missing. If you say "no", it walks the pillar question by question.